The summary line on the Security posture page states how many controls passed and how many the page counts. The Compliance API's Security posture response has no score or counts, so a client derives them from the `controls` array. Passed is the number of entries with `rating` `passed`. The total covers entries rated `passed`, `failed` or `not_attested`, minus those with `status` `attestation_not_enabled`. In Python, with the parsed response in `body`:

```python
controls = body["controls"]
passed = sum(c["rating"] == "passed" for c in controls)
total = sum(
    c["rating"] in ("passed", "failed", "not_attested")
    and c["status"] != "attestation_not_enabled"
    for c in controls
)
```